Roles, permissions, approval chains and audit controls that an organization has already configured in Workday continue to apply when a request arrives from Claude. That is the claim of a Claude marketplace listing, which states: "Each request follows the roles, permissions, approval chains, and audit controls already configured in Workday." The listing belongs to Sana from Workday, the connector that links Claude to Sana.